Anyone deciding which Java and Kotlin target to use in a React Native Android app that embeds the Zoom Meeting SDK can look at what the SDK sample does: it targets 17. That number is recorded as an observation in the Android setup notes of the Zoom plugin's React Native Meeting SDK skill, a partner-built plugin in anthropics/knowledge-work-plugins on GitHub. It should be checked against the compatibility matrix for the app's React Native, Gradle and Kotlin versions.